**Wordsmith before and after Claude: a comparison**

Anthropic's case study of Wordsmith, a maker of AI legal technology for in-house teams, contrasts the earlier state of affairs with the results reported after the company adopted Claude.

| Area | Before | After |
|---|---|---|
| Contract review | Paralegals needed three to four days to analyze a 400-page bundle against compliance playbooks. | The platform processes a 400-page bundle with 300-point compliance checks in 4-5 minutes. |
| Drafting | The capability was "fairly useless." | Drafting became the platform's most-used feature. |
| Data handling | Privacy concerns, especially in the European Union, were a barrier to adoption. | Data stays ephemeral and jurisdiction-locked for EU and US requirements. |
| Engineering tools | The team held many licenses that it later dropped. | The team uses Claude Code extensively. |

Two further figures belong with the table. Usage frequency per user doubled within months of the upgrade to Claude. On the engineering side, the move to Claude Code delivered a 20-30% improvement in developer velocity and accelerated feature development, according to the case study.

The data handling row differs from the others because it concerns a precondition for use. Legal teams needed absolute clarity on how data was handled, they needed jurisdiction controls, and they had to be able to hand detailed security documentation to their own clients. The case study states that without those guarantees adoption remained impossible, whatever a tool could do technically.